After ten days of vacation, Mei returned to find that a half-finished dependency upgrade Claude had been handling was now filed as done. She never closed it and hadn't merged anything.

This is expected in a Claude Code project, part of the Projects public beta on Pro, Max, Ultra, Team, and Enterprise plans. Each task in a project runs as a thread, and the Overview pane's **Threads** tab lists threads marked done under **Resolved**. A thread gets there in one of three ways: the user marks it done from the thread's menu, Claude marks it done once the user has taken the last step, such as merging its pull request, or it resolves automatically after a week with no activity. Mei's thread took the third route. To continue the upgrade, she finds it under **Resolved** and reopens it from the same thread menu.